**Approving an MCP skill before its files are downloaded**

A user can approve a skill even though the host has not fetched its files, and a supporting file might be requested only much later. The approval still covers that file, because what was approved is the entry's `resources` set of URIs, SHA-256 digests and sizes, and the late file is checked against that set on reading. SEP-2640, the Model Context Protocol Skills Extension proposal created 2026-04-23 (Final), calls this content-bound approval, and binding to the set instead of retrieved bytes lets it coexist with on-demand fetching.